**Building FHIR APIs**

Engineers building healthcare endpoints on the FHIR data standard deal with R4 resources, with SMART authorization and with patterns for designing endpoints. Those three areas make up the scope of a general-audience skill in Anthropic's experimental Claude for Healthcare plugin. Its name is `fhir-developer`, its path in the plugin is `skills/fhir-developer`, and like the plugin's other skills it is loaded only when relevant.